**Q: Claude just built our dashboard and deck, and now our director wants results by age group plus a closer look at one program. Do I have to start over in a new chat?**

There's no need to restart. In the Claude app, you can continue the same conversation and use follow-up prompts to extend the visualization suite. For the demographic view, ask something like: "Create an additional analysis sheet showing how satisfaction and completion rates vary by participant age group and zip code." That breakdown helps show which communities you serve most effectively. For the single program, ask Claude to generate a deep-dive PowerPoint, such as one for a Mental Health First Aid program that shows quarterly trends and participant testimonial themes and compares results to national certification standards.